**I assumed a Zoom General App set up with User OAuth could be authorized for everyone in the account. Is that how it works?**

No, account-wide authorization belongs to the other OAuth type. A General App, the modular Zoom Marketplace app type, uses one of two OAuth types, and you choose just one. Admin uses admin scopes (`*:admin`) and is authorized either for the entire account or for specific users. User relies on user scopes, and each person authorizes only themselves, which the App Types reference in the partner-built Zoom plugin for Claude calls self-service. If the app has to cover the whole account, Admin is the type that matches.